**Worked example: five chat uploads, five different label answers**

A reviewer at a Claude Enterprise organization calls Get file metadata in the Compliance API for five files that members uploaded to chats. She is checking Microsoft Purview sensitivity labels, classifications such as Confidential that the API reports in beta through the `purview_sensitivity_labels` field.

*File 1, a spreadsheet.* The response contains:

```json
{
  "purview_sensitivity_labels": {
    "type": "found",
    "labels": [
      {
        "label_id": "1e5447a7-0548-4856-b1af-4c253c3ad016",
        "entra_tenant_id": "f44a5b26-9898-45b5-9cf1-e62a1a758d3c",
        "set_at": "2026-09-30T14:02:11Z",
        "has_protection": false
      }
    ]
  }
}
```

She records the GUID in `label_id`, which every entry carries. The remaining fields are filled here, but on another file they could be `null` or missing. She also notes that a `found` list holds at most 16 labels and can be incomplete or even empty.

*File 2, a password-protected Word document.* The `type` is `unreadable`: Anthropic couldn't read a label. A damaged or older-format Office file can produce the same answer.

*File 3, a screenshot.* The `type` is `not_applicable`, because Anthropic doesn't read labels from images.

*File 4, a 45 MiB PDF.* The `type` is `not_checked`. Files over 30 MiB aren't read for labels, and a read that didn't finish gets this value too. Had she seen a `type` outside these four, she would have handled it as `not_checked`.

*File 5, an old presentation.* The field is missing altogether. A missing or `null` field means that Anthropic recorded no answer, and an upload from before labels were on is one cause. Other causes include an organization that doesn't get labels and some ways of adding a file. She marks this file as unknown, since it can still have a label, and looks at the Activity Feed, which might show it.